# Change plan review: attaching a CMEK to one workspace on Claude Platform on AWS

**Proposed change:** attach a customer-managed encryption key (CMEK) to the `production` workspace on Claude Platform on AWS. The organization doesn't offer Enterprise Frontier Safeguards to customers of its own. The plan expects Access Transparency, which logs views of covered content by Anthropic personnel to the Compliance API Activity Feed, to follow.

**Comment 1, missing prerequisites.** The plan begins with the attachment. Anthropic can refuse it unless the Compliance API is on and the organization is approved for Access Transparency, so both belong ahead of it.

**Comment 2, no owner for the toggle.** Someone has to enter the Claude Console from the AWS Console with the Admin role and turn on **Compliance API** at https://platform.claude.com/data-controls/compliance. The IAM policy needs `UpdateComplianceSettings` for that switch and `ListComplianceActivities` for reading the feed afterward. `AnthropicFullAccess` grants both.

**Comment 3, overstated scope.** The plan says "enabled for the organization". Scope is decided by the first of these cases that fits:

1. The organization carrying customers' traffic while offering them Enterprise Frontier Safeguards gets it one workspace at a time, and the key doesn't enable it organization-wide.
2. Claude Platform, Claude Platform on AWS, and Claude Models on Google Cloud (Anthropic managed) get it only for the workspace that the key is attached to.
3. Claude Enterprise gets it for the whole organization, without coverage of content in claude.ai.

The second case applies, so the plan should name `production` alone.

**Comment 4, sibling organizations.** Remove the line that lists two other organizations under the same parent organization as covered. This attachment doesn't turn on Access Transparency for them.